A flight-aware spend forecast is the method that one skill in the Display & Video 360 Skills - Automations.app plugin uses to diagnose budget pacing in Google Display & Video 360 (DV360). The diagnosis covers both insertion-order and line-item pacing. In the plugin's Claude marketplace listing, the skill with this description is `dv360-budget-pacing`.